An administrator who wants the Claude Desktop app to send no crash reports or product analytics to Anthropic can turn them off completely with configuration keys. While they remain on, conversation data and user data are scrubbed from them before anything leaves for Anthropic. These telemetry controls apply to Claude Desktop on third-party (3P), the mode in which inference runs through the organization's configured provider.